**Worked example: planning around the Claude Sonnet 4.5 deprecation**

Suppose a small team runs a product whose summarizing feature calls Claude Sonnet 4.5 through the Claude API. In early October 2026 a developer reads Anthropic's changelog and finds the entry dated September 30, 2026, which says: "Claude Sonnet 4.5 is deprecated and retires on the Claude API on November 30, 2026." The team has three questions to settle.

*How much time is there?* The gap between the announcement on September 30 and the retirement on November 30 is two months. Reading the entry in early October, the team has the rest of October and nearly all of November, and it schedules the work to be done ahead of November 30, since Anthropic stated that applications still calling the model must change before that day to keep working.

*Which model should replace it?* Anthropic named one in the same entry: "We recommend moving to Claude Sonnet 5.5." The team takes that recommendation and makes Claude Sonnet 5.5 its target.

*Where are the steps written down?* The entry refers readers to the migration guide, which Anthropic described as having a checklist for each starting model, meaning the model that an application is migrating from. Because the summarizing feature starts from Claude Sonnet 4.5, the developer picks that model's checklist and works through it.